Insufficient evidence, in the audit-support skill of Anthropic's finance plugin, covers five things that do not support a SOX control test. Verbal confirmations alone fall short and must be corroborated. So do undated documents, evidence without an identifiable performer or approver, and generic system reports that lack date/time stamps. The last item is a note reading "Per discussion with [name]" that has no corroborating documentation behind it.